**Tool calls present in a response but not executed**

Earlier tool calls can survive in a Claude API response after a schema mismatch, yet a Python or TypeScript SDK tool runner generally leaves them unexecuted, with some exceptions. If an output format is set, the runner may also raise `pydantic.ValidationError` (Python) or `AnthropicError` (TypeScript), matching what `client.messages.parse()` raises. This is the tool runner's handling of `schema_enforcement_failed`, which models later than Claude 5.5 can return.